**I'm calling `unwrap` on a Managed Agents webhook in Java and passing only the body and headers. Where does the signing secret come from? Is it my API key?**

It is a separate value from your API key. An Anthropic Java SDK client built with `fromEnv()` reads the webhook secret from the `ANTHROPIC_WEBHOOK_SIGNING_KEY` environment variable, and the beta method `client.beta().webhooks().unwrap(...)` uses it when checking the signature of a Claude Managed Agents webhook.

```java
import com.anthropic.client.okhttp.AnthropicOkHttpClient;

// Picks up ANTHROPIC_WEBHOOK_SIGNING_KEY
var client = AnthropicOkHttpClient.fromEnv();
```

API credentials are resolved by the same `fromEnv()` call but from other places: `ANTHROPIC_API_KEY`, `ANTHROPIC_AUTH_TOKEN`, or an `ant auth login` profile. Set `ANTHROPIC_WEBHOOK_SIGNING_KEY` in the environment of the process that receives your webhooks.